`cleared_thinking_turns` appears in the `applied_edits` entry that the Claude API returns for thinking block clearing, the `clear_thinking_20251015` strategy of context editing (beta). It gives the number of thinking turns removed, and `cleared_input_tokens` beside it gives the number of input tokens removed. The entry sits in the response's `context_management.applied_edits` array and has this shape:

```json
{
  "type": "clear_thinking_20251015",
  "cleared_thinking_turns": 3,
  "cleared_input_tokens": 15000
}
```